**Q: Claude wrote my mod, but Claude Code never loaded it and never even prompted me. What blocks that?**

In three situations a mod Claude writes doesn't load and Claude Code doesn't ask to load it:

* **Nobody can approve it.** The session is in `dontAsk` mode, or it is the `claude -p` run that writes the mod, in a permission mode that asks first.
* **The workspace isn't trusted.** In an interactive session, you haven't accepted the trust prompt for the directory.
* **Mods are disabled.** You started with `--safe-mode` or `--bare`, you set `disableAllHooks`, or your organization's managed settings block the mod.

Also confirm with `claude --version` that you have v2.1.287 or later.